In one Claude Platform setup, the application controls a browser and hands back either screenshots or page state, while Claude decides what to do in the page. Claude can click and type, and it can also target element references in addition to pixel positions. That ability comes from member tools aware of the page, among them `find`, `read_page`, `get_page_text` and `form_input`. All of them belong to the browser use tool.